The Azure-hosted option of Microsoft Foundry, named Microsoft Foundry (hosted on Azure), lists six models for mid-conversation system messages: Claude Opus 5.5, Claude Opus 5, Claude Opus 4.8, Claude Sonnet 5.6, Claude Sonnet 5.5 and Claude Haiku 5.5. The feature is available there through the Messages API. A developer uses it by appending a message with `role` set to `"system"` to the `messages` array, which adds an instruction without editing the top-level `system` field or invalidating the cached prefix.